# Code review: the `--environment` flag in a Claude Code dispatch script

A script that dispatches sessions from the Claude Code CLI passes this argument (the ID is a placeholder):

```text
--environment env_example
```

**Blocking: wrong kind of ID.** An ID that begins with `env_` belongs to an Anthropic-hosted environment, and Claude Code rejects such IDs when they are given to `--environment`. To target an Anthropic-hosted environment, remove the flag and choose the environment with this command instead:

```text
/remote-env
```

**If a self-hosted environment was intended.** The flag takes the self-hosted environment's `ccpool_` ID:

```text
--environment ccpool_example
```

In that form it overrides both the `/remote-env` pick and the fallback, for that invocation only. It needs Claude Code v2.1.224 or later, so check the version on the machine that runs the script.

**What happens with no flag.** Claude Code uses the `/remote-env` pick. If there is none, it takes the Anthropic-hosted environment when the user's list contains one. Failing that, it takes the first listed environment that is not a bridge environment.

**Why bridge entries are skipped.** A bridge environment is an entry that Remote Control registers to stand for the user's own machine. Remote Control joins the web and mobile interfaces to a session on that machine, which uses the local network and files. The entry does not describe a cloud environment, and the fallback passes over it.